**A conversation after two engineering teams merge**

Priya's team and Tomás's team now share one product, and both build on the Claude Messages API, the Claude Platform interface for direct model prompting. They use different clouds and are comparing notes.

**Tomás:** We reach Claude through Google Cloud. Someone told me that only one of the Google variants supports the Messages API.

**Priya:** Both do. Claude Models on Google Cloud comes as Anthropic managed and as Google managed, and the Messages API is available for all models on each one.

**Tomás:** Your side is on AWS. I take it that means Bedrock.

**Priya:** It can, but AWS has three listed routes. Amazon Bedrock is one, Amazon Bedrock (bedrock-runtime) is a separate entry, and Claude Platform on AWS is the third.

**Tomás:** Does one of them cover more models than the other two?

**Priya:** Not for the Messages API. All three show it as available for all models.

**Tomás:** The analytics group has asked about Microsoft Foundry. Would they get a reduced version of that support?

**Priya:** No. Foundry lists the Messages API as "Available" for all models, which is exactly how the Claude API itself lists it.

**Tomás:** Then for the merged architecture document, I can write that AWS offers three supported routes, Google Cloud offers two, and Microsoft offers Foundry.

**Priya:** Yes, and use the full platform names, since "Bedrock" alone is ambiguous between two entries. Keep the claim to the Messages API too, because that status describes this one feature.